**Filling gaps in an adoption dashboard**

Amara reports on how staff use Claude. Her PHP dashboard matches add-ons to other records by name, which is fragile. It also can't show how many files each person moves through connected services or how many of their requests carry a label.

Two releases of the Anthropic PHP SDK added the analytics data she lacks:

- Version 1.22.0 (2026-12-16) added plugin IDs to organization plugin analytics.
- Version 1.23.0 (2026-12-18) added connector file upload and download counts to user analytics.
- Version 1.23.0 also added each user's tagged request count to the analytics users report.

Upgrading to 1.23.0 or later gives Amara all three. She joins plugin rows on their IDs, takes the connector counts from user analytics, and takes the tagged request count from the analytics users report.